**Feeding form field positions from Claude into code**

A form-extraction service needs to know where each field sits on a scanned page, in a form its code can load directly. Claude can supply the positions, just as it can for tables, chart elements and UI components in OCR, chart parsing or UI location work, giving boxes or points in pixels. To receive JSON rather than sentences, the developer describes the desired shape, for example an object carrying one `[x1, y1, x2, y2]` array per element found. The Claude API feature that takes this schema is structured outputs.